"Delete the old one, then save the new one" is how a developer at a parking-payments startup sketched a credential refresh, with both calls running in the agent's sandbox.

On Claude Managed Agents (beta), in a `limited` cloud sandbox, this plan can leave the agent with nothing. Sandbox code should not archive or delete a vault, or a vault credential, in order to replace it. Once the archive or delete call succeeds, the old vault credential can never be used again. That stays true if the second call, the one saving the replacement, fails.

The Claude API rejects some calls from `limited` sandboxes, and calls that save vault credentials are among those to be made elsewhere. The developer should save the new credential from their own machine, a CI job or the startup's servers.